**Does a new push rerun the classifier?**

If a Claude Approvals classifier's run read the pull request's commit messages, every later push is able to trigger a fresh run. A push that alters the diff doesn't always discard the previous answer, though. That answer can survive when the push touches only covered files and their rules don't name the classifier, or when the situation is one of the cases listed for the `reuse` key. Team and Enterprise organizations can use Claude Approvals during its public beta.